**Q: Am I right that updating a Zoom webinar's live stream and changing the stream's status are two separate calls?**

They are separate. The Zoom Meetings API uses PATCH for both, but on different paths. The reference in the Zoom plugin of Anthropic's knowledge-work-plugins repository lists three operations for a webinar's live stream:

```
GET   /webinars/{webinarId}/livestream
PATCH /webinars/{webinarId}/livestream
PATCH /webinars/{webinarId}/livestream/status
```

The GET request reads the live stream details (`getWebinarLiveStreamDetails`). PATCH on the same path updates the live stream (`webinarLiveStreamUpdate`). PATCH on the longer path ending in `/status` updates the live stream status (`webinarLiveStreamStatusUpdate`). The path segment is written as one word, `livestream`.